**Why a chart appears under MCP metrics results in Claude Code**

A chart that shows up beneath MCP metrics results in Claude Code, or one drawn on request, comes from a built-in mod named easel. Anyone who doesn't want charts drawn automatically can open `/config` and switch them off there. Availability depends on platform and plan: macOS and Linux, with a Pro or Max plan, or with a Team or Enterprise plan where it is available. The November 20, 2026 release, Claude Code 2.1.330, introduced easel.